Last time he managed his team's Claude Console organization, the developer of a board-game rules assistant couldn't recall afterward which of his saved logins he had been working under. He guessed, and isn't sure he guessed right.

The cause is that an admin sign-in with the `ant` CLI, `ant auth login --profile admin --admin`, changes the active profile to `admin`. To return afterward, he has to know where he started. The step that records it comes before the sign-in:

```bash
ant profile list
```

The output lists his profiles, and an asterisk marks the active one. He writes that name down, signs in with the `org:admin` scope, and does the work. At the end he reactivates the noted profile; if it was `default`, the command is `ant profile activate default`. Until then, his other shells keep using the `admin` profile as well.